**How can I check which protocol version an open mcpdo connection ended up with?**

Two commands in the experimental `mcpdo` client, part of the MCP Inspector package, answer that at different levels of detail:

```bash
mcpdo connections/list
mcpdo connections/show my-server
```

`connections/list` is the quick overview. It tags each open connection `[legacy]` or `[modern]`, which tells you the protocol era in use. `connections/show <name>` goes deeper on one connection and gives the negotiated protocol version, the server info and the capabilities. It also includes the list of supported versions, but only when the server was probed.